`ENV histchars=` opens the shell setup that a custom sandbox image for self-hosted Claude Managed Agents workers takes over from the local experiment. The setup makes the worker's `bash` tool run each command as the agent wrote it: `!` isn't treated as a history reference, completion doesn't consume tabs, and no history file is used. All four lines go before any `USER` line.

```dockerfile
ENV histchars=
RUN printf '\nset disable-completion on\n' >> /etc/inputrc
ENV INPUTRC=/etc/inputrc TERMINFO=/etc/terminfo HISTFILE=/dev/null
RUN test -r /etc/terminfo/d/dumb
```

The `/etc/terminfo` path fits Alpine with `bash` installed.